Claude Tag connectors are the only way that Claude Tag, the Claude app that works in Slack channels, signs in to tools outside Slack when it is working in a channel. They are added from the **Claude's connectors** tab. The first credential added there for a given service is active in every workspace and every channel from the moment it is saved. An admin who wants a connector to reach only some channels has to plan that narrower reach before adding the connector, because the first credential goes live everywhere immediately.